**Q: When three research firms give three different market sizes, I figured the Pitch Agent's pitch-deck skill picks the best one and uses it as the consensus number. Is that how it works?**

It isn't. For market sizing / TAM (total addressable market) slides, the skill's Content Mapping Reference in Anthropic's `anthropics/financial-services` repository notes that multiple sources may have different estimates and says to map each one to table rows. When several sources are shown, the table should also include a consensus/summary row. That row has to be worked out: "Consensus figures require calculation from individual sources." One of the reference's verification questions asks directly whether the consensus is calculated correctly and "not just copied from one source", so reusing one firm's figure as the consensus fails that check.